An IT administrator at a wealth advisory firm keeps an inventory of every add-on that staff use with Claude. An adviser has asked for MSCI's, and the inventory form wants a count of the tools it brings and a rough grouping.

The MSCI Connector for Claude lists 24 tools on its Claude marketplace page. One of them, `calculate_metrics`, stands apart. The other 23 can be sorted by a short label in the middle of each name:

- `index`: nine tools, such as `fetch_index_data`
- `pa`: one tool, `get_pa_help`
- `pci`: three tools, such as `get_pci_measure_detail`
- `tpm`: three tools, such as `get_tpm_context`
- `rai`: four tools, such as `get_rai_catalog`
- `at`: three tools, such as `get_at_server_info`

She writes 24 on the form, records `calculate_metrics` on its own line, and enters the six groups under it. She also notes MSCI's statement that access through the connector is entitlement-based.